**`allowedMcpServers` in the console JSON replaces the computer's list**

The `allowedMcpServers` list in the JSON on the Enterprise Admin Console's **Claude Code** page replaces any `allowedMcpServers` list in a computer's managed settings. Where such a list exists, the administrator copies the computer's entries into the console JSON and leaves out a `serverUrl` entry of `*`, because that entry allows every remote MCP server. Each local server is written as a `serverCommand` entry, such as this one:

```json
{ "serverCommand": ["node", "/opt/example/mcp-server.js"] }
```

Once the JSON list contains a `serverCommand` entry, a `serverName` entry doesn't match a local server in Claude Code.